**I'm pretty new to this, and I've built a little assistant where Claude calls my database search function. Sometimes the function blows up. Should I just send back nothing and move on?**

Send back an informative error message instead. In Claude API tool use, Claude requests a call to a tool (a function you have described to it), and your application runs it. When that run fails, handle the error gracefully and tell Claude what went wrong, because that information is what lets it adapt its approach.

Suppose your `search_database` tool was given a table name that doesn't exist. A message that names the missing table and lists the valid ones gives Claude something to correct. An empty reply or a bare "failed" offers nothing to work from.